**Thinking off plus a very high effort level in Claude Code**

Some models, Opus 5 among them, don't accept an effort level above `high` together with extended thinking turned off. Effort is the level that sets how deeply a model reasons. On the Anthropic API, Claude Code handles the models it knows have this limit by lowering what it sends. A user who has set `alwaysThinkingEnabled` to `false` and chosen a higher level for Opus 5 has the request go out at effort `high`.